**Symptom: a scheduled deployment can't start sessions after workflows were switched off**

*Setting:* self-hosted Claude Managed Agents on Kubernetes. Dynamic workflows (beta) let an agent write a script that starts many agents, which the server executes as a workflow run.

**What changed.** An operator added this to the settings file and applied it:

```yaml
workflows:
  enabled: false
```

**Cause.** With dynamic workflows off, the server won't start a session with an agent that still has them. An agent whose multiagent type is `multiagent_20261001` has workflows unless its definition disables them, and a scheduled deployment or client may still use an earlier version of an agent that has since been updated.

**Fix.** List the agents and pick out those of type `multiagent_20261001`. Ask each owner to turn workflows off in the agent's workflow settings. Then ask the creators of scheduled deployments and clients on an earlier version to switch to the new one. These steps belong before the server change.

**Confirming the server switch.** The setting goes in the settings file, not `.env`. Try creating an agent with this multiagent configuration:

```json
{ "type": "multiagent_20261001", "workflows": { "type": "enabled" } }
```

A `400` error that includes `this server runs no workflows` shows the switch took effect.

**Related symptom: runs are still working.** That is expected, because open runs continue until they finish or are ended. List them:

```bash
kubectl -n cma-server exec deployment/cma-server -- /usr/local/bin/cma-server sched -config /etc/cma-server/config.yaml runs
```

Replace `runs` with `end-run <session-id> <run-id>` to end one; it can't be resumed afterward. Use the earlier object names if the server values file has `earlierNames: true`.